**Briefing: The Runtime Rules of the Zoom Video SDK for Linux**

The partner-built Zoom plugin in the `anthropics/knowledge-work-plugins` repository includes a skill named `video-sdk/linux`. The skill guides development with the Zoom Video SDK for Linux, a C++ library, and its documentation is based on version 2.x of that SDK. Three of its rules govern how a running application handles memory, events and threads.

The first rule concerns raw data, meaning the YUV420 video and PCM audio that the SDK exposes to an application. The skill says to always use heap memory mode for raw data. For video, the initialization parameter is set like this:

```cpp
init_params.videoRawDataMemoryMode = ZoomVideoSDKRawDataMemoryModeHeap;
```

The second rule concerns events. According to the skill, the SDK requires a GLib main loop. A loop built from `while` and `sleep` does not dispatch SDK events, so the application must use `g_main_loop_run()`.

The third rule concerns threads. The skill states that every SDK call must be made on the main thread. A call issued from a background thread returns error 2, which is named Internal_Error. When code on another thread needs the SDK, it uses `g_idle_add()` to schedule that call on the GLib main thread.

The second and third rules fit together: `g_main_loop_run()` gets SDK events dispatched, and `g_idle_add()` moves SDK calls onto the GLib main thread where they are allowed.